To cover January 8 through January 15, 2025 in daily buckets, a Claude Console organization writes the window as two timestamps in the URL, next to the bucket size:

```text
starting_at=2025-01-08T00:00:00Z&ending_at=2025-01-15T00:00:00Z&bucket_width=1d
```

The version and the Admin API key go in headers, shown here as cURL flags:

```bash
-H "anthropic-version: 2026-10-21" \
-H "x-api-key: $ANTHROPIC_ADMIN_KEY"
```

Both pieces are sent to `https://api.anthropic.com/v1/organizations/usage_report/messages`, which is the usage endpoint of the legacy Usage and Cost API on Claude Platform. A key scoped to a single workspace doesn't work there.